**Q: Last sprint I made an agent with `ant beta:agents create`. It's the same CLI, so `ant apply` can take it over, right?**

Sharing the CLI makes no difference. Anthropic's `ant apply` cannot adopt a Claude Managed Agents resource that was created another way, whether with `ant beta:agents create`, through an SDK or in the Console. Applying a file that describes your agent creates a second agent beside the first.

You can accept the new, file-managed agent as the one you maintain from now on. Alternatively, keep the original outside `ant apply`: update it with `ant beta:agents update --agent-id ... --version N`, track its ID yourself, and refer to it from other resource files by that ID (`agent_01...`).